To read a federation rule from a shell, set `FEDERATION_RULE_ID` to the rule's ID and set `ANTHROPIC_API_KEY` to an OAuth access token that has the `org:admin` scope. The second variable must not contain an Admin API key, which this route does not accept. Then run:

```bash
curl https://api.anthropic.com/v1/organizations/federation_rules/$FEDERATION_RULE_ID \
    -H 'anthropic-version: 2026-10-21' \
    -H "Authorization: Bearer $ANTHROPIC_API_KEY"
```

The token is sent as a bearer value in the `Authorization` header. This command calls the Claude API's beta Get Federation Rule endpoint.